**Go developer here, about to hand-roll an HTTP client for the Claude API. I assume Anthropic doesn't publish anything for Go?**

It does. Anthropic's official Go SDK lives at github.com/anthropics/anthropic-sdk-go. It was first released in alpha on December 17, 2024, on the same day as the alpha release of the official Java SDK. The Go SDK then moved from alpha to beta on March 31, 2025, and from beta to its first stable release on May 22, 2025. Look at that repository before writing your own client, and treat any article that calls the Go SDK alpha as dating from its first few months.